Nadia builds a Python server whose functions only fetch public weather data from an outside service and change nothing. She would like the host application to know these calls are harmless lookups, so users are not necessarily asked to approve every single one.

Tool annotations in the Model Context Protocol (MCP) carry that signal. With the Python MCP SDK, version 2.4.0 or higher, she defines one set that both tools share:

```python
from mcp.types import ToolAnnotations

WEATHER_TOOL_ANNOTATIONS = ToolAnnotations(
    read_only_hint=True,
    destructive_hint=False,
    idempotent_hint=True,
    open_world_hint=True,
)
```

These tell a host that the tools only read data and that the data comes from an outside service, so the host can, for example, run them without asking the user to confirm each call. Annotations are hints and not guarantees: a host should rely on them only for servers it trusts.